Suppose a job is paging through local sessions, the ones that run on users' machines, and the Compliance API briefly cannot list them because of load or a backend condition. Nothing came back for that page, so moving the `page` cursor forward would be a mistake. The job should back off exponentially and ask for the same page again. This transient condition shows up as a 503 `overloaded_error` whose message reads "The local-sessions index is temporarily unavailable. Try again shortly."